During a design review, someone asks which hosts a shipment-tracking agent's browser can contact. The developer points to the company's outbound allowlist, then remembers that the browser runs at a hosted browser service. The agent is written with the beta browser toolset in the Claude TypeScript SDK and calls `claude-sonnet-5-6`.

The company's allowlist answers nothing here. With a hosted browser, the provider controls egress (the browser's outbound connections) and host isolation, and the customer's own egress policy doesn't apply there. The only check the developer has on the browser's requests is the driver's request hook, since request interception still runs in the developer's process. The next step is to find out what the hosted browser's network can reach. A Python SDK agent on a hosted browser is in the same position.